An office-automation agent built on Claude emits a mix of outputs: screenshots, web previews, PDFs, data files and slide decks. Its developer wonders which ones reviewers can view inside the eval report.

The full report viewer in the Claude API eval hill-climbing workflow decides from each attachment's `kind`:

| `kind` | Display |
|---|---|
| `image`, `svg` | inline |
| `html` | sandboxed scrollable iframe |
| `pdf` | browser's native viewer |
| `json`, `text` | a `<pre>` block |
| anything else (`file`: docx, pptx and so on) | download chip |

Each of the rendered kinds comes with a Hide/Show toggle. A slide deck is attached to the trace turn that produced it like this:

```json
{"role":"assistant","content":"...","attachments":[{"kind":"file","ref":"v2/out/case_3.pptx"}]}
```

Reviewers see a download chip for that deck, while the screenshots display inline. The lite report performs none of this rendering; with it, people open the referenced files themselves.